**Why Claude may ask questions before starting a long task**

Fewer interruptions during a multi-step job come from settling open points early. For that reason, Claude may respond to an initial prompt with questions about how the work should be handled, and then lay out a plan in the sidebar for you to look over. With those answers gathered at the start, the job can more easily proceed from beginning to end. This pattern is what to expect in Cowork, the workspace in Claude.